A bakery chain's regional manager has just had an offer accepted, and the new store supervisor starts in two weeks. She has no list of what must happen before then, or of what the first months should look like.

The `onboarding` skill in the HR plugin (`human-resources`), found in Anthropic's GitHub repository anthropics/knowledge-work-plugins, is written for this moment. It has Claude generate an onboarding checklist and first-week plan for a new hire. Its description names four occasions for using it: someone has a start date coming up, the pre-start task list of accounts, equipment and buddy needs building, Day 1 and Week 1 need scheduling, or a new team member needs 30/60/90-day goals. The manager's request touches all four. The plugin is primarily designed for Cowork, Anthropic's agentic desktop application, and also works in Claude Code.